**Test plan: caching rules for a Claude API request builder**

This plan covers a helper that assembles Claude API requests. It can emit explicit markers (`cache_control` on a content block) and the top-level `cache_control` field that enables automatic prompt caching. Both default to a 5-minute TTL and accept `ttl: "1h"`. Each case lists the builder's input, the platform rule and the expected behavior of the helper.

| Case | Input | Rule | Helper should |
|---|---|---|---|
| 1 | 2 explicit markers on earlier blocks plus the top-level field, all 5-minute | Mixing is supported | Send it |
| 2 | 4 explicit markers plus the top-level field | All 4 breakpoint slots are taken, so the API returns a 400 | Refuse |
| 3 | Last block marked 1-hour, top-level field 5-minute | Differing TTLs on the last block return a 400 | Refuse |
| 4 | Last block and top-level field both 5-minute | Automatic caching is a no-op | Send it, and flag the redundant field |
| 5 | System-prefix marker at its default, top-level field `ttl: "1h"` | A 1-hour entry after a 5-minute one breaks the longer-TTL-first rule | Refuse |
| 6 | System-prefix marker `ttl: "1h"`, top-level field at its default | Valid, because the longer TTL leads | Send it |
| 7 | Target model or platform lacks automatic caching | The top-level field is rejected | Emit explicit markers only |

Case 5 deserves a regression test of its own. An agent loop moving to the 1-hour TTL needs the setting on the system-prefix marker and on the top-level field, and changing only the latter is an easy slip. Cases 3 and 4 differ solely in whether the TTLs match, so they should be tested as a pair.